**Chatty support bot on Claude Haiku 4.5, hundreds of turns, and I resend every thinking block. Surely that pile fills the window and runs up my bill?**

It doesn't on that model. Claude Haiku 4.5 keeps only the thinking of the turn in progress. As soon as you send a user message that isn't a tool result, the earlier thinking blocks are stripped. Stripped thinking from earlier turns takes no room in the context window, doesn't count toward `max_tokens` and isn't billed.

A tool result doesn't trigger the strip, so thinking from earlier requests of the current turn still uses the window and is billed as input. With prompt caching, expect cached messages to miss from the first stripped block.